**Pod runs as `inference-worker` in namespace `inference`. What goes in `match` on the Claude federation rule? And what does `*` do?**

Kubernetes projected tokens put `system:serviceaccount:<namespace>:<service-account>` in `sub` and the audience you projected in `aud`. A Claude API Workload Identity Federation rule matches both:

```json
"match": {
  "subject_prefix": "system:serviceaccount:inference:inference-worker",
  "audience": "https://api.anthropic.com"
}
```

A trailing `*` turns `subject_prefix` into a prefix match. For example, `system:serviceaccount:inference:*` accepts every Kubernetes service account in the `inference` namespace. Use that form only if all of them should map to the same Anthropic service account; otherwise keep the full namespace and name, as specific as the workload allows.